**Q: A lost phone buzzed with a Claude notification about 20 seconds after I signed its owner out. Did the call fail?**

That timing is within the normal window. The beta Claude Enterprise Admin API sign-out (`POST /v1/organizations/users/{user_id}/sign_out`) removes the push-notification registrations that Claude holds for the person's phones, desktop apps, and browsers, and notifications to them then stop. The removal runs asynchronously. It's usually done within a minute and in rare cases takes longer, and the 200 response doesn't confirm it. These registrations belong to the person's account and not to your organization, so the removal reaches their other organizations and any individual plan as well.